Tomasz, a backend developer at a travel company, got the first batch of his organization's key configurations and tried to reach the second batch by counting: he added `?page=2` to the URL, as he would on many websites.

That isn't what the parameter expects. In the Claude API's beta List External Keys endpoint (`GET /v1/organizations/external_keys`), the optional `page` query parameter is a string that carries an opaque cursor, a token to pass back as received. The value comes from the `next_page` field of the previous response.

Tomasz stores that value in a shell variable, `NEXT_PAGE`, and sends it back:

```bash
curl "https://api.anthropic.com/v1/organizations/external_keys?page=$NEXT_PAGE" \
    -H 'anthropic-version: 2026-10-21' \
    -H "Authorization: Bearer $ANTHROPIC_API_KEY"
```

Each response supplies the cursor for the page after it. He repeats the request with each new cursor until `next_page` comes back null, which means that no more results exist.